Auditing the quality of CLAUDE.md files, recording what a session taught, and keeping project memory up to date are the three aims of one plugin in Anthropic's `claude-plugins-official` repository on GitHub. That plugin sits in the repository's `/plugins` folder, which holds plugins developed and maintained by Anthropic, under the path `plugins/claude-md-management`. Its name is the CLAUDE.md Management Plugin.